Missed detail in answers about a dense chart or a technical drawing can be reduced markedly by letting Claude Sonnet 5.5 work on the image itself. Below `high` effort the improvement doesn't appear for technical drawings, and it is largest for them at `xhigh` and `max`. For charts it holds whichever effort level is set. What the model needs is a tool that can crop the image, zoom in on it, or run code on it.